**Helping a user diagnose a bad file path in a slash command**

A path passed to a Claude Code slash command can fail because of a typo, because the file was deleted or moved, or because permissions are insufficient. An error message can echo the path, list those three as COMMON CAUSES and offer checks under SUGGESTIONS: review the spelling, confirm that the file exists with `ls -la $(dirname "$1")`, and inspect permissions with `ls -l "$1"`. The condition that triggers the message is:

```markdown
if [ ! -f "$1" ]; then
```

Anthropic's plugin-dev plugin includes this check in the error-message template of `documentation-patterns.md`, a reference of its command-development skill.